**The round folder as a lab notebook**

An experiment is worth little if nobody can later say what was changed, what was tested and what happened. Eval hill-climbing on a Claude-powered app (`/claude-api hillclimb`) answers those questions with one directory per round, written `vN/`.

*What was changed?* `change.patch` holds the diff. It is the record of the round's edit and the means of undoing it cleanly. A first-ever artifact, such as a skill file the app never had, is still recorded as a diff, taken against `/dev/null`.

*What was tested?* A patch shows only a difference, so the folder also keeps the entire artifact as it stood after the edit: the system prompt, the skill file (`v4/skill.md`, for instance), or whatever else is being tuned. To learn what round 4 ran with, a reader opens that one file instead of applying patches 1 through 4 in order.

*What happened?* Three levels of detail are stored. `summary.json` carries the aggregate, `results.jsonl` carries the per-case results, and `traces/` has a transcript for each case and repetition, named `<id>_rep<k>.json`.

A newcomer may be surprised to find transcripts of test cases, the held-out ones, in `traces/`. They belong there, because the report and the before/after pairs shown at the end cannot be built without them. Deleting them would not be what protects the held-out signal. That protection comes at the Analyze step, where the next change is proposed and only the train files are handed over.